A company runs a contract-review product on Claude and resells it to many business customers. The developer writing its onboarding flow planned one switch that gives every new account the same protective setup. Some accounts, however, may not qualify.

On Claude Platform, the setup in question is Enterprise Frontier Safeguards (EFS), and not every end customer can get it through the platform that serves them. The onboarding flow therefore needs a decision point instead of a blanket switch.

The EFS customer eligibility rules govern that decision in two parts. They set how the platform establishes a customer's eligibility when it onboards them. They also set how the platform serves customers who end up without EFS. For the contract-review product, the flow has one branch for eligible customers and a second branch for everyone else.